**Is there a size limit on `read_page` output? I remember something like 50,000 characters.**

You remember correctly. The `read_page` tool in the Claude Messages API's browser toolset, which returns a page's accessibility tree, caps its output at 50,000 characters.

When a page exceeds the cap, narrow the read in one of two ways. Pass `ref`, an element reference from an earlier read, to get only the subtree under that element. Or pass a smaller `depth`, the maximum tree depth, which is 15 by default. This input applies both:

```json
{
  "ref": "ref_7",
  "depth": 5
}
```